**How to register an Amazon S3 bucket as External Storage with the Claude API**

Create External Storage is a beta Claude API endpoint that registers a bucket from your organization's own cloud account. These steps cover an S3 bucket.

1. Collect three values: the 12-digit ID of the AWS account that owns the bucket, the bucket's name and the bucket's AWS region.
2. Check the name. Drop the `s3://` prefix. What remains must be 3 to 63 lower-case letters, digits and hyphens, and it must start and end with a letter or digit.
3. Put the values in `provider_config` as `account_id`, `bucket_name` and `region`, with `type` set to `"aws"`. `provider_config` is the only required body parameter. Its other form, `type: "gcp"`, is for Google Cloud Storage. The `display_name` and `user_profile_id` parameters are optional.
4. Send the request with `efs-2026-10-01` in the `anthropic-beta` header, which the beta requires. The `anthropic-version` header shown below is optional.

```bash
curl https://api.anthropic.com/v1/organizations/external_storage \
    -H 'Content-Type: application/json' \
    -H 'anthropic-version: 2026-10-21' \
    -H 'anthropic-beta: efs-2026-10-01' \
    -H "Authorization: Bearer $ANTHROPIC_API_KEY" \
    -d '{
          "provider_config": {
            "account_id": "111122223333",
            "bucket_name": "acme-inference-data",
            "region": "us-east-1",
            "type": "aws"
          }
        }'
```

5. Read `status.type` in the response. New storage is saved as `pending_configuration`, because verification happens at activation and not at creation.

Choose the region with the activation step in mind: activating the storage fails if Anthropic can't use buckets in that AWS region.